A deputy general counsel at a software company has two new disputes: one where the company is suing a customer and one where it is being sued. She asks whether the side recorded for each is only a label or changes the later analysis.

It changes the analysis. In the litigation-legal plugin from Anthropic's claude-for-legal repository, the role recorded by the `/matter-intake` skill drives downstream skills. Plaintiff-posture matters route risk triage to case value and contingency economics. Defense-posture matters route it to exposure, reserves and insurance tender.

Her claim against the customer would therefore be triaged on case value and contingency economics, and the suit against the company on exposure, reserves and insurance tender. The role is set during the intake's identification step, from the list `plaintiff | defendant | claimant | respondent | investigated`.